Old Mac line endings, where a carriage return has no line feed after it, cause a file to be refused when a Claude for Government administrator adds a skill on its own. Release 2026.12.02.1 introduced that refusal as a breaking change and also widened the kinds of invisible text that get a file refused, leaving previously added skills untouched. The check belongs to skill uploads on the **Plugins** card, a feature from release 2026.11.24.1 that takes one skill as a `.skill` file or a zip of its folder.